**Mapping a Go work item onto `HandleItemOptions`**

*New to the Go SDK. I have an `item` claimed from the Claude Managed Agents work poller for our self-hosted environment. Which of its fields goes where?*

Four of the five options come from the item, and the environment key comes from your configuration:

```go
worker.HandleItem(ctx, environments.HandleItemOptions{
	WorkID:         item.ID,
	EnvironmentID:  item.EnvironmentID,
	SessionID:      item.Data.ID,
	EnvironmentKey: environmentKey,
	WorkSecret:     item.Secret,
})
```

The session ID is nested at `item.Data.ID`, whereas `item.ID` identifies the work item. Always set `WorkSecret`, because sessions with memory stores fail at claim time without it. When a webhook triggered the work, make these calls in a goroutine off `context.Background()` rather than inside the HTTP handler: a session run outlives the webhook delivery timeout.